A developer migrating an invoice-extraction pipeline to a current Claude model plans to try cheaper combinations of model and effort level. His rule is that a candidate replaces the current setup if it clears the quality floor "comfortably", but he has no number for that word.

The missing number is the noise bar: how far the eval's score moves when the configuration stays the same. It should be measured before the model × effort cost walk begins. There are two ways to get it. He can run the incumbent configuration (the setup to beat) repeatedly, or he can compute pass@k over results files that he already has.

With the noise bar known, two decisions become concrete: the margin over the quality floor, and the promotion rule for naming a new incumbent. A candidate whose margin falls inside the noise bar gets a second run before promotion.